Aisha is on call for a game studio's infrastructure. Tonight she has to swap out an old access key and check capacity on a Temporal environment that is already running. She works from a terminal and has no application code to change.

Her tasks belong to `temporal-ops`, a skill in the Temporal plugin for Claude. The plugin's marketplace listing says it administers and diagnoses running Temporal Cloud or self-hosted Temporal Server environments via CLI, meaning the command-line tools `temporal` and `tcld`, and it adds "not SDK code." The operations it names include namespace CRUD (create, read, update, delete), Cloud capacity/APS, and API-key rotation.

Aisha selects "Add to Claude" at claude.com/marketplace/plugins/temporal and describes the key rotation and the capacity check. For building workflows with a Temporal SDK, the same plugin has a different skill, `temporal-developer`.